# Worked Example: Reviewing Entities Ahead of a Financing

Suppose an in-house attorney expects a financing and uses the entity-compliance skill from the corporate-legal plugin in Anthropic's claude-for-legal repository. The company in this example is hypothetical. The attorney starts with the health audit, `/corporate-legal:entity-compliance --audit`, and these findings follow from the skill's rules.

- One subsidiary has no `confirmed_good_standing` date. The audit flags it as a risk, because a transaction could require a certificate on short notice.
- The parent's confirmation is more than 12 months old. It is labeled stale, and the anticipated financing is a reason to refresh it.
- A `dormant` subsidiary has a formation_date older than 5 years, which makes it a dissolution candidate. Keeping it means annual fees, registered agent fees and continuing compliance obligations.
- Another entity lacks a formation_date and shows up as a data gap.
- The practice profile (CLAUDE.md) marks intercompany agreements as partial, so the audit flags relationships that likely need agreements, such as parent-subsidiary services, IP licenses and loans.

Next the attorney addresses the items with `unknown` or `overdue` status:

```
/corporate-legal:entity-compliance --sweep
```

Each one comes up in turn with this prompt:

> [Entity] / [State] / [Filing type] — currently showing as [status].
> Has this been filed? If yes, when and what was the fee?

Every confirmation updates the tracker, and a completion summary ends the sweep.

What remains is outside the skill. It does not pull good standing certificates, so the attorney obtains them manually or through the registered agent. It also does not file anything, so any overdue filing goes to the attorney, outside counsel or the registered agent.